Project tags and Claude Tag, both in beta, belong to a set of Claude Admin API endpoints reserved for Claude Enterprise (claude.ai) organizations. Plugins and spend limits are in that set as well. So are Claude Academy enrollments, with one more restriction: organizations with HIPAA readiness enabled cannot use them. None of these endpoints is available to a Claude Console (Claude Platform) organization.